**Decision guide: `allowWrite` or `denyWrite` in the Claude Code sandbox**

Two keys under `sandbox.filesystem` change where commands running in Claude Code's sandbox can write. Each is an array of path strings that use the sandbox path prefixes: `/` for an absolute path, `~/` for the home directory, and `./` or no prefix for the project root in project settings or `~/.claude` in user settings. Both keys are unset by default.

**Choose `allowWrite` when a command needs more room.** While it is unset, sandboxed commands have the default write access, which includes the working directory, the per-user temp directory, and directories added with `--add-dir`, `/add-dir`, or `permissions.additionalDirectories`. Add entries when a subprocess such as `kubectl` or a build tool has to write outside the project. The key can go in any settings file, with limits on project and local settings. This example lets a build write under `/tmp/build` and lets `kubectl` update your kubeconfig:

```json
{
  "sandbox": {
    "filesystem": {
      "allowWrite": ["/tmp/build", "~/.kube"]
    }
  }
}
```

Keep directories on `$PATH`, system configuration, and shell startup files out of this list, since code written there can run outside the sandbox later.

**Choose `denyWrite` when a location has to stay unchanged.** It blocks writes to specific paths, even ones inside a directory that is otherwise writable. Any settings file can hold it, and Claude Code merges the entries across every settings scope the session loads. To stop sandboxed commands from changing system configuration or installing binaries, put this in `settings.json`:

```json
{
  "sandbox": {
    "filesystem": {
      "denyWrite": ["/etc", "/usr/local/bin"]
    }
  }
}
```